**Q: Setup's done. Which regulatory-legal command first?**

`/regulatory-legal:reg-feed-watcher`. That is the suggestion made by the cold-start-interview skill of the regulatory-legal plugin in Anthropic's claude-for-legal repository. The command checks regulatory feeds for what's new and produces a filtered digest of rulemaking, guidance and enforcement, measured against your watchlist (the regulators you chose to follow). The skill recommends it as a first run because it shows immediately whether the feeds are calibrated to your materiality threshold, the filter that decides whether a development appears right away, in the weekly digest, or not at all.